**Q: I'm cancelling my Claude Max plan. I assume that disconnects my banks from Personal Finance automatically?**

It doesn't. Once your paid plan ends, you can't open Personal Finance and Claude can't read your accounts in chats, but the banks stay linked until you unlink them. If you don't plan to come back, unlink them before the plan ends. If you might return, leaving them linked has a benefit: when you subscribe again, your banks and dashboard are as you left them, although a bank may ask you to sign in again. Personal Finance is in beta on Pro, Max, and Ultra plans in the US only, and it isn't available on Free, Team, or Enterprise plans.